Running short on time between a part-time paralegal job and finals, Sofia notices two oddities in her professor's old Property exams. One unit from this semester has never been tested, and one topic on earlier exams is missing from her syllabus. She wonders what to drop.

The exam-forecast skill in the claude-for-legal law-student plugin calls these absent patterns and notes both kinds during its cross-exam analysis. For topics covered in class that have never been tested on past exams, its guidance is "don't skip these, but don't weight them heavily either". For topics tested on past exams that are not in the current syllabus, it judges that they are "probably not coming back". Sofia keeps the untested unit in her review with light weight and treats the off-syllabus topic as unlikely, though not certain, to return.